After her team retired an old identity certificate, Amara put the new certificate and key in place, yet every request from her open Claude Code session still comes back from the company gateway with an HTTP error.

How the gateway refuses the old mutual TLS (mTLS) client certificate decides what happens next. If it resets the connection or rejects the TLS handshake, Claude Code (v2.1.232 or later) treats that as a connection-level failure and re-reads the files set in `CLAUDE_CODE_CLIENT_CERT` and `CLAUDE_CODE_CLIENT_KEY`. Amara's symptom is the other case: requests that keep failing with an HTTP error after the files have been replaced. The fix there is to restart Claude Code, which reads the certificate and key at startup and so loads the new pair.